**Architecture note: several viewers on one Managed Agents session (Python SDK)**

Suppose an operator dashboard and a customer chat window both watch the same Claude Managed Agents (beta) session, each through its own stream connection. Both want previews: the `event_start` and `event_delta` events that deliver reply text incrementally, ahead of the buffered `agent.message`.

**Each viewer opts in separately.** The chat window's request does nothing for the dashboard, because the setting belongs to a connection and not to the session:

```python
with client.beta.sessions.events.stream(
    session.id, event_deltas=["agent.message"]
) as stream:
    for event in stream:
        ...
```

If the dashboard sees buffered events with no preview events, check first whether its own call passed `event_deltas`. If it did, the turn may have run on a different thread; `GET /v1/sessions/{session_id}/threads` reveals which one.

**Deltas reach only an open, opted-in connection.** The rule is identical for the session-level stream and for every session thread stream. Reconnecting replays nothing, and no call exists for requesting missed deltas.

**A viewer that joins mid-reply waits.** When the operator opens the dashboard after a model request has begun, that connection gets no deltas for the in-flight event. The reply appears once the buffered `agent.message` is emitted.

**History cannot backfill a preview.** Preview events are never stored. They are absent from `GET /v1/sessions/{session_id}/events` and from each thread's event history, so the dashboard builds its past view from buffered events alone.